After a fintech team puts a new LLM gateway in front of Claude Code, input costs for long sessions climb sharply. The dashboards show no errors, and every request returns success, so the finance analyst tracking spend is puzzled.

A likely cause is that the gateway has silently broken prompt caching, the reuse of already processed context at the cached token rate. Claude Code sends `cache_control` markers with its requests. If a gateway removes the markers while still returning success, the entire conversation history bills as uncached input on every turn.

The removal can be a side effect. A gateway that converts block-form system content to a plain string drops the marker the same way. The team should check for both behaviors and have the gateway forward the markers unchanged, which caches the same as the provider's own endpoint. This also applies to a custom `ANTHROPIC_BASE_URL`.